**Anthropic's data retention policy for covered models**

Anthropic's data retention policy for covered models, effective June 9, 2026, requires that prompts submitted to covered models and the outputs they generate be retained for 30 days. The retention supports Anthropic's safety work and holds on every platform where these models are offered. Covered models are Mythos-class models, along with future models of similar capability that Anthropic designates as covered. All other Claude models are unaffected and stay under the current terms.